The security model of MCP tunnels on Claude Platform (research preview) stacks three independent layers on every request to a private Model Context Protocol (MCP) server. Outer mutual TLS (mTLS) between Anthropic and the transport provider, with IP validation, stops unauthorized clients from reaching the tunnel. Inner TLS from Anthropic's back end to your proxy prevents payload inspection by the transport provider or any network intermediary. OAuth on each MCP server guards against unauthorized use of MCP tools by authenticated tunnel traffic.